**Recognizing older key names in a Claude Desktop on 3P configuration**

A configuration written for a Claude Desktop on 3P (third-party) version earlier than 19.28495.0 may use older names for two Capabilities settings. The workspace VM disk size was then set with `coworkVmDiskSizeGB`, and its current name is `workspaceVmDiskSizeGB`. The allowed egress hosts were then set with `coworkEgressAllowedHosts`, and that key is now `allowedEgressHosts`. The Admin Console supports both of these settings as well.